**Why Claude refused every upload, or dropped a download, from your connector**

When Claude refuses your MCP server's entire upload response, even though most files in it were described correctly, one bad entry can be the cause. Downloads fail differently: the file is missing from the result, or an error takes the place of the result. Both outcomes are what to expect when a host, a query, a header, or a field breaks one of Claude's rules. The entry to inspect is the target, the object in the experimental `io.modelcontextprotocol/files` MCP extension that tells Claude where a single file goes or where to fetch it.